**Q: I've heard the Dagster+ plugin for Claude can create alert policies but has no tool for removing them. Is that so?**

That's mistaken, because `delete_alert_policy` is one of its tools. Dagster+ MCP, the plugin in the Claude marketplace, lists seven tools for alert policies:

```
create_or_update_alert_policy
delete_alert_policy
get_alert_policy
get_alert_policies_as_document
get_alert_policies_for_job
get_alert_policy_notifications
list_alert_policies
```

Creating and updating share a single tool name, `create_or_update_alert_policy`. The spelling varies among the `get_` tools: `get_alert_policy` and `get_alert_policy_notifications` use the singular "policy", while `get_alert_policies_as_document` and `get_alert_policies_for_job` use the plural. Creating alert policies is one of the actions that the plugin lets you take directly from a conversation with Claude.